**Decision guide: which part of "What We Shipped" fits a Claude Code user's need**

A Claude Code user deciding whether to watch Anthropic's on-demand webinar "What We Shipped: Feature Updates, Tips, and Live Q&A with the Claude Code Team" can compare a need against the three things that Anthropic says the webinar covers.

*The need is to learn what is new in Claude Code.* The walkthrough of recent releases addresses this. It goes through new features and improvements, and according to Anthropic it also explains why the team built them and how to adopt them.

*The need is to see how the team works.* The practical tips and tutorials are the relevant part. They come straight from the Claude Code team and draw on the workflows that its members use day to day.

*The need is to get a question answered.* The live Q&A is where attendees' questions are answered directly by the people building the product.

*The need is to keep up over time.* Anthropic presents the webinar as a monthly look at what the Claude Code team has shipped and at how to get the most out of Claude Code.

Whichever part applies, the featured speakers all come from Anthropic: Kacie Jenkins of Claude Code Marketing, along with Thariq Shihpar and Adam Wolff of Claude Code.